# SDK-Rendered, Self-Rendered and Hybrid Video Compared

The Meeting SDK (Windows) skill in the Zoom plugin of anthropics/knowledge-work-plugins rates three ways to build a custom Zoom meeting UI. In SDK-rendered UI the SDK draws the video, in self-rendered UI the app draws raw frames, and hybrid combines the two.

| Feature | SDK-rendered | Self-rendered | Hybrid |
|---|---|---|---|
| Rendering effort | Minimal | High | Medium |
| CPU usage | Low | Higher (unless GPU) | Medium |
| Code complexity | Low | High | Medium |
| Time to implement | Hours | Days | Hours + targeted raw data |
| Active speaker tracking | Built-in (`VideoRenderElement_ACTIVE`) | Manual | Mix |
| Screen share display | Built-in (`ICustomizedShareRender`) | Manual from raw data | Mix |

With SDK rendering, the SDK owns decoding and rendering, the D3D pipeline, frame timing, and video quality and resolution scaling. What remains for the developer is the window's creation, size and position, the visibility and placement of participants through `SetPos`, the choice of active speaker or gallery layout, custom buttons and toolbar, and the background color set by `SetBkColor`.

Self-rendering shifts much more work onto the app. It writes all the rendering code, converts YUV420 frames to RGB or BGRA for display, and manages frame buffers and timing, and it uses more CPU if it is not GPU-accelerated. In exchange it can apply filters, watermarks, overlays and effects, give each participant a separate window, offer picture-in-picture, record or stream with effects applied, and build any layout.